A developer who tightens network access for a Claude Managed Agents (beta) cloud environment may wonder whether the agent will lose the files and memory stores attached to it. It will not, and an attached GitHub repository is retained in the same way. These attachments remain available no matter which hosts are allowed, so their availability is independent of the environment's `allowed_hosts` setting. The help center of a support agent could be the sole entry, and the attachments would still be usable.